# Changing tools mid-conversation in the Anthropic TypeScript SDK

The tool runner in the Anthropic TypeScript SDK, `BetaToolRunner`, is a beta helper that calls the model, runs the tools the model requests and sends back their results. Editing the `tools` array partway through a conversation is costly, because everything sent up to that point misses the prompt cache. The `inline-tools-2026-09-15` beta avoids this by delivering a tool change as a message. The runner's `addTools()` and `removeTools()` methods build that message, and every request keeps sending `tools` exactly as it was first passed.

The runner never switches the beta on for you, so list it in `betas`. Below, `anthropic` is an SDK client, and the tools and `database` are application objects.

```ts
const runner = anthropic.beta.messages.toolRunner({
  model: 'claude-sonnet-5-6',
  max_tokens: 1000,
  betas: ['inline-tools-2026-09-15'],
  messages: [{ role: 'user', content: 'How many orders shipped late last week?' }],
  tools: [readFileTool],
});

for await (const message of runner) {
  if (database.justConnected()) {
    runner.addTools(queryDatabaseTool);
  }
  if (database.justDisconnected()) {
    runner.removeTools(queryDatabaseTool);
  }
}
```

Like `tools`, `addTools()` accepts runnable tools (those with a `run` function) and raw definitions, and the model receives the complete definition in both cases. It does not accept a runnable toolset, nor a raw definition of a toolset the runner already has. An `mcp_toolset` definition additionally requires its server to be in `mcp_servers`, a parameter that `addTools()` leaves alone.

Delivery follows fixed rules. All changes made while handling one message are combined, in the order you made them, into a single `role: "system"` message placed directly after that turn's tool results. Changes made before iteration starts come after the initial messages. When a turn is paused (`pause_turn`), it is returned as it came, and the changes travel with the request after that one. Anything still queued when the run finishes is never sent.